**Do Claude Code cloud sessions leave an audit trail, and what happens to the machine when I walk away?**

For Anthropic-hosted Claude Code cloud environments, the answer to the first part is yes: all operations in cloud sessions are logged for compliance and audit purposes.

As for the machine, cleanup is automatic. The virtual machine (VM) that runs a session is reclaimed after a period of inactivity, so you don't have to shut it down yourself. You can also delete a session at any time.

These controls describe Anthropic-hosted environments. Sessions that an organization routes to a self-hosted environment run on that organization's own infrastructure instead.